**Before and after: product management at Anthropic with Claude Cowork**

Anthropic's guide "How teams at Anthropic use Claude Cowork" profiles four internal teams and treats product management as its example of cross-functional work. The comparison below follows the guide's account of how the product managers (PMs) worked before and after they began stacking plugins, meaning that they layer several Claude Cowork plugins in one session instead of relying on a single PM plugin.

**Before.** PM work spans dozens of activities a day, and most of it happens in meetings. The guide names the failure mode as things slipping through the cracks: a meeting decision that nobody wrote down, or a customer insight from a sales call that never reached the product requirements document (PRD). Before Claude Cowork, Claude couldn't help with strategy, roadmaps or PRDs, because it lacked the organizational context to say anything useful.

**After.** The guide reports that PRDs get written from real data and customer context rather than generic templates. Claude does three things in producing one:

- It pulls the usage numbers.
- It surfaces the relevant customer feedback.
- It drafts against the team's own PRD structure.

**The change in the role.** With the stacked plugins collecting the inputs and producing the draft, Anthropic describes the effect on the person in one sentence: "The PM's job shifts from gathering to deciding." Claude assembles the numbers and the customer feedback, and the product manager decides what to do with them.